A developer at an online tutoring company is building a Windows app and wants a side panel that shows every small-group room in the current Zoom meeting. In the Zoom Windows Meeting SDK these are breakout rooms, and the Data role, `IBOData`, is the interface for reading them. Listing takes two steps. `GetBOMeetingIDList()` returns an `IList<const zchar_t*>*` of room IDs, and `GetBOMeetingByID(roomId)` turns each ID into an `IBOMeeting*`.

The breakout rooms example in the Zoom plugin's meeting-sdk skill treats a null ID list as meaning there are no breakout rooms. It also null-checks each room before using it.

```cpp
IList<const zchar_t*>* roomIds = data->GetBOMeetingIDList();
if (!roomIds) {
    std::cout << "[BO] No breakout rooms" << std::endl;
    return;
}
for (int i = 0; i < roomIds->GetCount(); i++) {
    const zchar_t* roomId = roomIds->GetItem(i);
    IBOMeeting* room = data->GetBOMeetingByID(roomId);
    if (room) {
        std::wcout << L"  Room: " << room->GetBOName() << std::endl;
    }
}
```